# Decision guide: which Compliance API activity type answers the question

The `activity_types[]` query parameter of `GET /v1/compliance/activities` narrows the Compliance API feed to chosen types. It cannot be combined with `exclude_activity_types[]`. These four questions each map to one type.

**"Has the migration date of our pending domain claim changed?"** Filter on `domain_claim_deadline_updated`. It is recorded when Anthropic staff or an automated process moves the deadline. `domain_claim_id` (for example `"dclm_01Ab..."`) says which claim was affected. `action` is `"extended"` for a later date, `"shortened"` for an earlier date, or `"unspecified"`. For the actual dates, compare `previous_deadline_at` with `deadline_at`, and allow for either optional date-time field to be missing or null.

**"Whom have non-admin members asked us to invite?"** Filter on `end_user_invite_requested`. Each record shows that a non-admin member submitted an invite request for a new organization member, and `invitee_email` holds that person's address.

**"Which environment keys were generated?"** Filter on `environment_token_minted`. The feed says environment access token where the Claude Console says environment key. The record gives `token_id`, the `environment_id` that the token opens, and `token_name` if a name was supplied at generation.

**"Was a particular environment key revoked?"** Filter on `environment_token_revoked` and look for the `token_id`. The `environment_id` on the record is the environment that the token granted access to.

| Question | Activity type | Main fields |
|---|---|---|
| Deadline moved | `domain_claim_deadline_updated` | `action`, `previous_deadline_at`, `deadline_at` |
| Invite requested | `end_user_invite_requested` | `invitee_email` |
| Key generated | `environment_token_minted` | `environment_id`, `token_id`, `token_name` |
| Key revoked | `environment_token_revoked` | `environment_id`, `token_id` |